**A token is a token, so my prompt budget spreadsheet should carry over when we move to Claude Mythos Preview. Any reason to redo it?**

Yes, if the numbers came from a model older than Claude 4.7. A tokenizer is what splits text into tokens, and Claude Mythos Preview, along with Claude 4.7 and later models, uses a newer one. Identical text comes out at approximately 30 percent more tokens than on earlier models. Multiplying your old figures by 1.3 won't give exact results either, because the increase depends on the content and the shape of the workload. Run each prompt through `messages/count_tokens` again with `model` set to the model that will serve it, for example `claude-mythos-preview`, and replace the old counts.